**What's the command for an admin login with the Anthropic CLI that doesn't break my other commands?**

With `ant` 1.39.0 or later, run:

```sh
ant auth login --profile admin --admin --base-url https://api.anthropic.com
```

The `--admin` flag adds `org:admin`, the privileged OAuth scope for organization-administration endpoints, to the scopes that a login already requests. Because the existing scopes stay, other commands keep working. One exception applies: if the profile already stores `org:admin` alone as its scope set, there are no other scopes to preserve, so those commands won't work.

`--profile admin` puts the login on a profile named `admin`. The `--base-url` flag matters when `ANTHROPIC_BASE_URL` points at a proxy or gateway, since it keeps the login away from that host and sends it to `https://api.anthropic.com`.